**What an idle event's list of calls does not say**

An idle event (`session.status_idle`) in Claude Managed Agents can list tool calls, but being listed does not mean that a call is new. In a session with async tools, where the client starts calls as their events arrive, several idle events can name the same call, including one that is already under way in the client. Ensuring a single run per call is the client's responsibility. It does so by recording each call's event ID before starting and skipping IDs already recorded.